**The agent I created on Amazon Bedrock still shows `{session_id}` in my skill's S3 path. Shouldn't that have been filled in?**

Not in the agent object. For a Claude Managed Agents agent on Amazon Bedrock (beta), an `s3_mount` skill is an S3 folder that contains skills, and its `s3_uri` can use the template variable `{session_id}` as a folder name. The returned agent object gives that variable back exactly as written. The service replaces it with each session's own ID when that session is created. The returned `s3_uri` also has exactly one trailing `/`, so allow for that slash when you compare it with the value you sent.